**Q: In Claude Managed Agents I'd like my agent to read only `example.com/docs`, not the rest of that site. Can a domain list express that?**

A: Not at that level of detail. Web fetch, the tool Claude uses to retrieve webpages and PDFs, accepts domain lists in Managed Agents, but those lists must not contain paths. An entry like `example.com/docs` includes a path, so it isn't a valid choice there; list the domain without one.

Two restrictions are available, and both go on the `web_fetch` entry of the agent toolset: the domain lists, and `max_content_tokens`, which limits how many tokens fetched content can consume. Web fetch is on by default once the toolset is added, so that entry is where you narrow it. Managed Agents does not offer `max_uses`, `citations` or `cache_control` for this tool.